**Code review: loading and saving in the `VectorDB` class (Python, VoyageAI)**

The Claude Cookbook guide "Classification with Claude" (published May 19, 2024) stores embedded insurance support tickets in a small Python class named `VectorDB`, so that similar tickets can later be shown to Claude as examples. An embedding is a numeric vector that represents a text's meaning. This review covers the loading path, where `self.client` is a `voyageai.Client` and `self.db_path` is `"./data/vector_db.pkl"`.

```python
def load_data(self, data):
    if self.embeddings and self.metadata:
        print("Vector database is already loaded. Skipping data loading.")
        return
    if os.path.exists(self.db_path):
        print("Loading vector database from disk.")
        self.load_db()
        return
    texts = [item["text"] for item in data]
    batch_size = 128
    result = [
        self.client.embed(texts[i : i + batch_size], model="voyage-2").embeddings
        for i in range(0, len(texts), batch_size)
    ]
    self.embeddings = [embedding for batch in result for embedding in batch]
    self.metadata = [item for item in data]
    self.save_db()
    print("Vector database loaded and saved.")
```

**Early exits.** Two checks prevent repeated embedding work. Data already in memory ends the call at once, and an existing pickle file is read in place of calling VoyageAI. Texts are embedded and saved only when both checks fail.

**Batching.** The loop sends 128 texts per request to `voyage-2`, which lets the class handle collections larger than 128 documents. Each request yields its own list, so the next line flattens those lists into one.

**Persistence.** `save_db()` pickles three items: `embeddings`, `metadata` and the query cache serialized with `json.dumps`. It runs after loading and again after every search. Its counterpart `load_db()` restores all three and raises a `ValueError` when the file is missing.

**Why a cache exists.** VoyageAI limits accounts without an associated credit card to 3 RPM (requests per minute). The class therefore keeps query embeddings in `query_cache` and reuses them rather than embedding the same query twice.

Setup takes two lines:

```python
vectordb = VectorDB()
vectordb.load_data(data["train"])
```